**If a fetched web page contains text my footer-link regex matches, can it make the badge point to some other site?**

No. Claude Code's `footerLinksRegexes` setting renders clickable badges below the input box when a regex matches turn output, and it fills `{name}` placeholders in your `url` template from named capture groups. Captured values are URL-encoded, and the finished URL must share the template's literal origin.

```json
{
  "footerLinksRegexes": [
    {
      "type": "regex",
      "pattern": "\\b(?<key>PROJ-\\d+)\\b",
      "url": "https://issues.example.com/browse/{key}",
      "label": "{key}"
    }
  ]
}
```

Here the `key` capture fills a path segment, so the link stays on `https://issues.example.com`. A capture can supply a path segment or a query value, but it can't change where the link points. The setting goes in user or managed settings.